**Q: Checking my reading: in the mcp-builder TypeScript example, the search tool is marked read-only and non-destructive, and those flags go in the config object passed to `registerTool`?**

Correct. In the complete example of the Node/TypeScript MCP guide in Anthropic's mcp-builder skill (anthropics/skills, for projects already on v1 of `@modelcontextprotocol/sdk`), `server.registerTool` takes a name, a config object and a handler. The config holds `title`, `description`, `inputSchema` and `annotations`. Besides the two flags you mention, the example sets `idempotentHint` and `openWorldHint` to true. `UserSearchInputSchema` is the example's Zod input schema, `UserSearchInput` is the type inferred from it, and the description and handler body are placeholders.

```typescript
server.registerTool(
  "example_search_users",
  {
    title: "Search Example Users",
    description: `[Full description as shown above]`,
    inputSchema: UserSearchInputSchema,
    annotations: {
      readOnlyHint: true,
      destructiveHint: false,
      idempotentHint: true,
      openWorldHint: true
    }
  },
  async (params: UserSearchInput) => {
    // Implementation as shown above
  }
);
```